**Reading part of a past conversation (Python Agent SDK)**

An application built on the Python Agent SDK can load a slice of an earlier session's messages. It skips messages from the beginning with `offset`, caps the count with `limit`, and either points `directory` at a project or leaves it out to search all projects. The call needs no `await`, because it is synchronous and comes back at once with a `list[SessionMessage]`. The function is `get_session_messages()`, and its one required argument is the session ID.

```python
from claude_agent_sdk import get_session_messages

messages = get_session_messages(
    "550e8400-e29b-41d4-a716-446655440000",
    limit=20,
    offset=40,
)
```